**I'm confused. My `.env` file says `GITHUB_TOKEN`, but the observability agent example keeps mentioning `GITHUB_PERSONAL_ACCESS_TOKEN`. Did I name it wrong?**

Your name is right. The Claude Cookbook observability agent notebook (September 12, 2025, Claude Agent SDK for Python) uses both names at different stages. `load_dotenv(override=True)` loads your `.env` file, and the code reads the token as `GITHUB_TOKEN`. The GitHub MCP (Model Context Protocol) server, which runs in a Docker container, receives it as `GITHUB_PERSONAL_ACCESS_TOKEN`. That second name appears twice in the server config: under the `env` key, which supplies the value, and after Docker's `-e` flag.

```python
import os
from dotenv import load_dotenv

load_dotenv(override=True)
github_mcp = {
    "github": {
        "command": "docker",
        "args": [
            "run", "-i", "--rm",
            "-e", "GITHUB_PERSONAL_ACCESS_TOKEN",
            "ghcr.io/github/github-mcp-server",
        ],
        "env": {"GITHUB_PERSONAL_ACCESS_TOKEN": os.environ.get("GITHUB_TOKEN")},
    }
}
```